**Migrating the email-agent database with an inline script**

A migration for the email-agent demo (anthropics/claude-agent-sdk-demos repository) can be applied from the shell without creating a script file. The code opens `database/emails.db`, loads the SQL text of `add-imap-uid.sql` and executes it, and the whole thing is passed as one double-quoted argument, with single quotes around the strings inside. The command that accepts it is Bun's `bun run -e`:

```bash
bun run -e "
import { Database } from 'bun:sqlite';
import { readFileSync } from 'fs';

const db = new Database('database/emails.db');
const migration = readFileSync('database/migrations/add-imap-uid.sql', 'utf-8');
db.exec(migration);
console.log('Migration complete!');
"
```